**Which tools in the Control Plane plugin for Claude create, deploy, or delete things, and which ones deal with access?**

The Control Plane plugin's Claude marketplace listing gives its tools by name. For building and deploying, the list includes `build_image`, `deploy_app`, and `deploy_sandbox`. For creating resources there are `create_workload`, `create_gvc`, `create_domain`, `add_database`, and `create_app_files_upload_link`, and `delete_resource` covers removal. Four tools relate to access and security: `create_identity`, `create_policy`, `create_secret`, and `allow_workload_access`. The listing also says that secret values are generated by Control Plane or entered by you in the Control Plane Console, never in the chat.